**Q: New to Claude's computer toolset here. I keep seeing three "Screenshot" types in the Messages API reference and can't tell them apart. What is each one for?**

They cover three aspects of one action. In the Claude Messages API computer toolset, the `screenshot` action takes a screenshot of the screen. `ComputerScreenshotToolUseBlock` is the tool-use block representing that call, with `name: "screenshot"` and `toolset_name: "computer"`. `ComputerScreenshotInput` is the type of that block's `input` field, described as "Take a screenshot of the screen." `ComputerScreenshotConfig` is separate from the call itself: it holds the config overrides for `screenshot`.

The `scroll` action follows the same naming pattern, so its config overrides live in `ComputerScrollConfig`.